**The path parameter for reading a Claude API review notice**

*Q: I'm wiring up a small script to fetch a review notice, and I've got a few different IDs floating around, including case IDs. Which one goes in the URL, and how can I recognize it?*

The URL needs the notice's own ID. Get Review Notice, the beta Compliance review endpoint of the Claude API that reads one notice from Anthropic to your organization, has a single path parameter, `notice_id`. It is a string, and notice IDs have the form `rvn_...`, so the `rvn_` prefix is the thing to look for. Case IDs are something else; they show up inside the returned notice, in its `case_ids` array.

```
GET /v1/compliance/review/notices/{notice_id}
```